**Case-sensitive filesystems for self-hosted Managed Agents workers**

A case-sensitive filesystem is what Anthropic recommends for a self-hosted Claude Managed Agents worker that mounts memory stores, a beta feature on the Claude API. The worker writes each store's memories to disk, and case sensitivity keeps two memory paths that differ only in letter case from colliding. macOS volumes are case-insensitive by default, so paths of that kind do collide on a default macOS volume.